**Decision guide: three ways to provision MCP Tunnels**

MCP Tunnels is a private beta that lets Claude call MCP servers in a private network through Cloudflare's Tunnel service. Provisioning the tunnel works differently depending on how you deploy.

**You run Kubernetes and let Helm install releases.** This path is recommended for most customers. Load the Tunnels API token with `read -rs API_TOKEN && export API_TOKEN`, which hides the input, run the install, and revoke the token when it finishes:

```shell
helm install mcp-tunnel \
  oci://us-docker.pkg.dev/anthropic-public-registry/charts/mcp-tunnel \
  --version 0.1.0 \
  --namespace mcp-tunnel --create-namespace \
  -f values.yaml \
  --set api.token="$API_TOKEN"
```

**You run Kubernetes but apply manifests yourself.** Teams that render with `helm template` and deploy through `kubectl apply` or kustomize overlays should use external mode by setting `setup.enabled: false`. Provisioning becomes your job: create the tunnel separately through the Tunnels API, create Secrets for the credentials in advance, and name them in `external.tunnelTokenSecretName` and `external.serverCertSecretName`.

**You have a single host or VM.** Use Docker Compose. Start with the directory, where `chown` gives the container's UID 65532 write access to the bind mount:

```shell
mkdir -p mcp-gateway/{config,tunnel-data}
cd mcp-gateway
sudo chown 65532:65532 tunnel-data
```

Provisioning is then a one-time `docker compose run --rm setup`. The `setup` service sits in `profiles: ["setup"]`, uses the `us-docker.pkg.dev/anthropic-public-registry/images/mcp-gateway` image with entrypoint `/setup`, and runs `init --api-url=https://api.anthropic.com --output=dir:/data --token-version=1`. It reads `API_TOKEN` from the environment and mounts `./tunnel-data` at `/data`. Revoke the API token after this step as well.